**Keeping memory across sessions when you operate the workers**

Agent memory lets information carry over from one session to another in Claude Managed Agents, and the hosted guide Using agent memory explains the feature. A self-hosted server adds one requirement, which applies when you run workers of your own: the processes that execute the agent's built-in tools need a writable location for memory. That location is the directory `/mnt/memory`, which you provide to those workers.